**Using a private repository you cannot push to in a Claude Code cloud session**

Suppose your GitHub account can read a private repository but has no permission to push to it, and you want it available in a cloud session that is underway. From Claude Code 2.1.283 (September 25, 2026), the repository attached for reading in that case. The release notes listed this under cloud sessions, as an improvement to adding a repository to a running session.